A patent-research agent in Java runs long jobs with Claude. Its developer keeps a home-made token counter and wants the request itself to carry a token allowance for the job. The roadmap also lists clearing stale tool history and reaching tools on an MCP server.

Claude Platform has a feature for each: task budgets, context editing and the MCP connector. All three are beta in the Anthropic Java SDK, so they are called through `client.beta().messages()` and use `Beta`-prefixed types: `BetaOutputConfig` for the budget, `BetaContextManagementConfig` for context editing and `BetaMcpToolset` for the connector.

The budget is a `BetaTokenTaskBudget` nested inside the output config. The dots stand for the remaining builder calls.

```java
.outputConfig(BetaOutputConfig.builder().taskBudget(BetaTokenTaskBudget.builder()...))
```

Both the beta and non-beta packages define a `MessageCreateParams`. This agent must import the one from `com.anthropic.models.beta.messages`, because it matches the client path being called.